**Q: Is there one list of every plugin and skill in our Claude organization, including things employees made themselves?**

Yes. On Claude Team and Enterprise plans, the **Inventory** tab of **Plugins & skills** in **Organization settings** (the **Plugins** page in the layout with a **Library** group) puts the skills and plugins your organization governs into one table. The table covers:

* What your organization uploaded or syncs from a marketplace, meaning a repository or catalog that plugins come from
* Plugins from Anthropic's catalogs, which are Anthropic's default marketplaces
* What members created for themselves or shared

It also shows who can use each item. From the same place you review what you have, set each plugin's availability, and add your organization's own plugins.